Claude Sonnet 5 usage in a Claude Code session can come from auto mode, because it is the default model for the classifier that checks actions. When Claude Code makes its own classifier requests, they are combined with any other use of that model in one row. On v2.1.326 or later, with credentials like an API key, cloud account, or Enterprise `/login` sign-in, that row appears under `Usage by model` in the terminal's `/usage` dialog.